# Following one name through a Claude Enterprise MCP tunnel

The name that you give a route, the tunnel's mapping to an internal server, reappears in several places. Tracing the name `docs` shows how they relate.

It starts as the left side of a one-line route:

```yaml
docs: http://docs-mcp.example.corp:8080
```

Only lowercase letters, digits, and hyphens may appear in the name. The right side has the form `scheme://host:port`, and an `https://` scheme also requires `include_system_cas` or a mounted `ca_file` in the proxy settings. No path is allowed there. The route covers the whole host and port, so each path on it is exposed to Claude and to any process able to reach the proxy. A tunnel stack needs at least one such line.

Next, the route brings a new hostname, which the proxy's server certificate must cover. A wildcard certificate, like the one that the setup component provides, already does. Any other kind has to be renewed with one that includes the new hostname.

The name then leads the URL of the server's custom connector in claude.ai, and each MCP server has one connector. In `https://docs.abc123.tunnel.anthropic.com/mcp`, `docs` is the route name, `abc123.tunnel.anthropic.com` is the tunnel domain from the tunnel's page, and `/mcp` is the server's path.

Route hostnames also matter for sign-in. An OAuth authorization server that is internal, or whose source-IP allowlist blocks Anthropic, can have its own route together with split metadata. In that case the MCP server's `/.well-known/oauth-protected-resource` document must list that route's hostname in `authorization_servers`. Sign-in can fail otherwise, and the fix is to edit the document.